# Self-service administration for the MCP project

Routine administration of the Model Context Protocol (MCP) project is meant to become self-service through automation, and the project's shared infrastructure belongs to the same effort. David Soria Parra, Den Delimarsky, and Sambhav Kothari lead the working group behind it. A Discord channel for the group has not been listed yet. The group is called Infrastructure.